**Does risk detection only raise alarms, or does it tell me how to respond?**

*I expected a bare severity label for our self-hosted Claude Managed Agents agent and assumed the diagnosis would be on me.*

Each finding includes both an explanation and a recommendation. Expand it and read **What Claude found**, which describes what the agent did. Then read **What to do**, which recommends a fix. A third section, **From the transcript**, shows the evidence.

Take a support triage agent that followed instructions hidden in a ticket. That act is what the finding describes, and the fix in that case is to turn off tools the agent doesn't need.